**How to work through the Zoom Meeting SDK skill for Android**

These steps are for a developer who is building a native Android app with embedded Zoom meetings. They follow `zoom-meeting-sdk-android`, a skill in the partner-built Zoom plugin for Claude, which Anthropic hosts in the GitHub repository anthropics/knowledge-work-plugins at `partner-built/zoom-plugin/skills/meeting-sdk/android/SKILL.md`.

**Step 1: Read the supporting files in the order the skill gives.** Its "Start Here" list has nine entries:

1. `android.md`
2. `concepts/lifecycle-workflow.md`
3. `concepts/architecture.md`
4. `examples/join-start-pattern.md`
5. `scenarios/high-level-scenarios.md`
6. `references/android-reference-map.md`
7. `references/environment-variables.md`
8. `references/versioning-and-compatibility.md`
9. `troubleshooting/common-issues.md`

The sequence opens with `android.md`, continues through two concept files, one example and the scenarios, then three reference files, and ends with troubleshooting.

**Step 2: Begin with the default UI.** The Zoom Meeting SDK for Android can be used with a default UI or a custom UI. The skill advises using the default one to validate the first successful join or start of a meeting.

**Step 3: Hold off on custom UI until three things are stable.** They are authentication, meeting state transitions and permissions. The skill places the move to a custom interface after those conditions are met.

**Step 4: Use the runbook for quick checks.** `RUNBOOK.md` sits outside the numbered reading list, under the skill's Operations heading. The skill describes it as a "5-minute preflight and debugging checklist", so it applies both before running the integration and when something has gone wrong.